# How to clear Claude Tag data for one Slack channel

Claude Tag, Claude's presence in Slack, lets you clear a channel's stored data at three levels. Choose the smallest one that covers what you want gone.

## Remove a memory entry

Memory is the set of notes Claude saves for the channel. Anyone in the channel can tell Claude to forget an entry, and an Owner can delete entries from the scope's memory files. A scope is the channel's set of Claude Tag settings. The entry disappears from what Claude reads and from the memory files view, and Claude keeps responding. Earlier versions of the memory remain stored until the scope's data is deleted.

## Delete a routine

A routine is a scheduled or run-once task. An Owner can delete a channel's routine from the **Scheduled work** tab, or someone can ask Claude to delete it in the channel or direct message where it was set up. The sessions it ran are deleted with it. Pausing it there, or disabling it from the channel, keeps it on record.

## Remove the whole scope

1. If Claude should also stop responding, run `/remove @Claude` in the channel first.
2. As an Owner, open the channel's page and its **⋯** menu.
3. Select **Remove this scope**.

This deletes the channel's sessions and transcripts recorded up to that moment, threads still in progress included, plus its memory, routines, and published artifacts. The Slack channel itself doesn't change.

If you skip step 1, Claude stays in the channel. It still responds if the workspace's own setting is on, or if the workspace has no setting of its own and the **Slack** page's setting is on. The next time someone tags it, Claude starts fresh under the access inherited from the workspace.